A school bus contractor runs Claude's connection to its route planner on a mix of setups: one applied with Kustomize under a custom name, and one on a single host with Docker Compose. The developer wonders which renewal commands apply to which.

The certificate renewal steps for an MCP tunnel in Claude Enterprise follow a few rules, unless a step says otherwise. Helm commands use `values.yaml` and the name `mcp-tunnel`. Docker Compose commands run in the install's deployment directory. An install with another install name uses that name in place of `mcp-tunnel` in each of its steps and commands. Argo CD and `kubectl apply`, including Kustomize, follow the Helm instructions wherever the tool has none of its own.

For the Kustomize install, then, she follows the Helm instructions and substitutes the custom name.